A vulnerability in code that Claude writes can be stopped at two stages: during the Claude Code session, or later on the pull request. The pull request stage belongs to Code Review. The earlier stage belongs to the security-guidance plugin, which examines Claude's changes as they are made so that fewer problems get as far as the PR. Someone who wants an existing codebase scanned needs a different tool, because security-guidance looks at what Claude is changing rather than at code that was already there.